The team behind a sales-research agent connects it to two MCP servers: a CRM that signs in through OAuth, and an internal pricing service that accepts one fixed token. They wrote a background job to renew the CRM token before it expires, and the job keeps breaking.

Claude Managed Agents (beta, header `anthropic-beta: managed-agents-2026-04-01`) covers both servers with a vault, a store of credentials that Anthropic manages for the developer. A vault holds MCP credentials in two forms. OAuth credentials come with auto-refresh, which suits the CRM and replaces the home-made renewal job. Static bearer tokens suit the pricing service.

Each secret goes in as a separate credential through `POST /v1/vaults/{vault_id}/credentials`, or `client.beta.vaults.credentials.create` in the TypeScript SDK. The team then lists the vault in the session's `vault_ids`.